Sending Claude a message while it works gets a short reply in third-party (3P) deployments of Claude Desktop, at the cost of one extra model call per message. Users can additionally open a session in a separate window that comes with a sidebar and split view of its own. Both were improvements to the Code tab, released on 2026-12-22 in v19.56994.1.